# Worked example: Claude Code behind an LLM gateway on Windows

Priya uses Claude Code in PowerShell. Her administrator sends three instructions for the company's LLM gateway, which proxies requests to the model provider: add a routing header, read the key from the vault, and stop background traffic because the network only reaches the gateway.

**Routing header and background traffic.** She sets two variables next to her other gateway variables:

```powershell
$env:ANTHROPIC_CUSTOM_HEADERS = "X-Org-Route: prod"
$env:CLAUDE_CODE_DISABLE_NONESSENTIAL_TRAFFIC = "1"
```

The first sends a custom header in addition to the credential, written as one `Name: Value` pair per line. (A colleague on Zsh runs `export ANTHROPIC_CUSTOM_HEADERS="X-Org-Route: prod"`.) The second turns off nonessential requests such as version checks and telemetry. It also disables auto-updates, so Priya plans to update through a package manager or managed distribution. The fast mode availability check is suppressed too, and on the Anthropic API `/fast` may then report that fast mode is unavailable.

**Vault key.** She saves this line as `C:\scripts\get-gateway-key.ps1`:

```powershell
vault kv get -field=api_key secret/llm-gateway/claude-code
```

To make it the `apiKeyHelper`, the command Claude Code runs to fetch the credential, she references the PowerShell invocation in `%USERPROFILE%\.claude\settings.json`. Each backslash is doubled because JSON strings need them escaped:

```json
{
  "apiKeyHelper": "powershell -NoProfile -File C:\\scripts\\get-gateway-key.ps1"
}
```

**Cache lifetime.** Left alone, Claude Code reuses the helper's output for five minutes and then reruns the command. Priya wants 15 minutes, and the variable counts milliseconds:

```powershell
$env:CLAUDE_CODE_API_KEY_HELPER_TTL_MS = "900000"
```